**Q: I told Claude "plan a trip to Lisbon, I like food and culture." Surely that's enough? What else would it even need?**

That request leaves out most of what Claude uses to shape a travel itinerary. State the destination, the trip length, and interests more specific than generic categories: the particular experiences, neighborhoods or styles you care about. "Food and culture" could become authentic neighborhood restaurants where locals eat, Manueline and Pombaline architecture, and genuine fado experiences. Add the practical details that affect scheduling as well, such as your travel pace, group size and budget. For example, you might ask Claude for five days in Lisbon in early June, walking 8-10 miles daily instead of using transit.